`setVideoPreviewOption`, `setAutoJoinWhenVideoCreated` and `setUseBackwardFacingCameraByDefault` are the three setters that the Android Contact Center video pattern of the partner-built Zoom plugin (anthropics/knowledge-work-plugins) calls on the video service. They run after `init` and before `fetchUI()` shows the interface. The first receives the default preview option, and the other two both receive `false`:

```kotlin
service.setVideoPreviewOption(VideoPreviewOption.ZmCCVideoPreviewOptionDefault)
service.setAutoJoinWhenVideoCreated(false)
service.setUseBackwardFacingCameraByDefault(false)
```